Simplistic test cases are the result when an eval for a Claude-powered app is generated with no real examples behind it. Correcting them later takes more of the developer's effort than authoring cases directly. The approach that carries this risk draws on the app's system prompt, tool descriptions, docs and tests to produce inputs. In the `/claude-api build-eval` workflow it is known as synthesizing from the codebase, and it has the lowest fidelity of the four input sources.